Olu, a consultant, keeps each client's configuration on a separate volume. His Anthropic profiles for one engagement live there too, and he has been copying them back and forth by hand before starting Claude Code.

Setting `ANTHROPIC_CONFIG_DIR` ends the copying. This Claude Code environment variable overrides the path of the Anthropic configuration directory, which is the directory that contains your Anthropic profiles. Olu points it at the client volume before launching:

```bash
export ANTHROPIC_CONFIG_DIR="/mnt/client-a/anthropic"
claude
```

The export lasts for that terminal session, so another terminal can point at a different folder. Claude Code reads shell variables at startup, and a changed value takes effect the next time `claude` launches. For values under the `env` key of a settings file, no shell processes the text, so `~` and `$HOME` stay as typed and a path variable needs the absolute path.